Knowing whether a backup model really answered a Claude Fable 5.2 request sent with the beta `fallbacks` parameter takes two checks on the Claude API response. Looking for `fallback` content blocks is not enough, because sticky turns have none. And a fallback that ran may itself have refused. So Python code searches `usage.iterations` for a `"fallback_message"` entry, rules out a refusal, and reads the model name from `response.model`.

```python
iterations = response.usage.iterations or []
if (
    any(entry.type == "fallback_message" for entry in iterations)
    and response.stop_reason != "refusal"
):
    served_by = response.model
```